`/resume` in Claude Desktop (6.28899.6 or later, on Amazon Bedrock) continues a Claude Code session that is saved on a Linux or macOS SSH host. The steps are:

1. In **Code**, start a new session on the SSH host, in the folder that the earlier session ran in.
2. Before sending anything, type `/resume` in the message box, and select **Trust workspace** if asked.
3. Select a session and send a message.

The session uses the model and effort level that were selected when `/resume` was typed.